`BetaMessageContentAggregator` belongs with `client.Beta.Messages` in the Claude API C# SDK. An aggregator is a helper that collects a stream's events as they are read so that the SDK can build the final message. The beta class fills that role for beta streams, while non-beta streaming through `client.Messages` creates the unprefixed class:

```csharp
var aggregator = new MessageContentAggregator();
```

As with any stream in this SDK, the events are collected in a single pass, since each further pass sends a new request.